**Case study: how a customer's usage can land on the operator's bill**

Suppose an operator runs a research agent in a sandbox for each customer. The sandbox code isn't fully under the operator's control, so it uses Linked billing (Claude Platform OAuth, a Beta Service that can change and might not suit production use) and gives each sandbox that customer's OAuth access token, which can bill only that customer. Two mistakes can still send the charges to the operator.

**A leftover API key.** The sandbox image sets `ANTHROPIC_API_KEY`, and the launcher adds `ANTHROPIC_AUTH_TOKEN` with the customer's token. The `ant` CLI, and an Anthropic SDK client that reads the token from `ANTHROPIC_AUTH_TOKEN`, send the key instead, and Anthropic can bill the operator. The fix is to unset `ANTHROPIC_API_KEY` wherever a customer's token is in use.

**An empty lookup.** The operator's store has no token for a customer, and the null result goes straight to the SDK. The SDK might then fall back to the operator's own credential. The fix is to stop before constructing the client. In Python, where `find_token` is the operator's own function:

```python
customer_access_token = find_token(customer_id)
if not customer_access_token:
    raise RuntimeError("No access token for this customer")

client = anthropic.Anthropic(auth_token=customer_access_token)
message = client.messages.create(
    model="claude-opus-5-6",
    max_tokens=1024,
    messages=[{"role": "user", "content": "Hello, Claude"}],
)
```

In every client, the customer's token takes the place of the operator service account's credential. The SDK receives it as the client's authentication token, the `ant` CLI reads it from `ANTHROPIC_AUTH_TOKEN`, and a raw HTTP request carries it as a bearer token in `Authorization` without an `x-api-key` header.